**Question from a developer comparing two Bundles:** I'd like to check whether two Claude Tag Bundles hold the same token. I figured the list call hides secrets but fetching a single credential by ID would reveal them. Right?

**Answer:** Neither call reveals them. With the Claude Tag API, a beta for Claude Enterprise organizations, you have two read requests under `https://api.anthropic.com/v1/organizations/claude_tag/bundles/{bundle_id}`. `GET /credentials` returns that Bundle's credentials as a paginated list, and `GET /credentials/{credential_id}` returns just one. In both cases the credential's `auth` object, which holds its secret and settings, comes back with every secret field left out. You can compare names, `allowed_hosts`, `path_prefixes` and the non-secret settings, but token values can't be compared through these responses. Remember to page through the list so that you see every credential.